A volunteer organizing a youth football tournament has referee replies buried in her Live email, a fixture list saved online, and a crowded calendar. She wants to know how much of this she can hand to Claude.

With her personal Microsoft account connected through the Microsoft 365 connector, Claude can search her mail and files, which covers finding the referees' replies and the fixture list. It can draft and send email, manage her calendar, and create or update files in OneDrive, so a revised fixture list can be saved there.

Some Microsoft features are outside the connection. A personal account doesn't currently include SharePoint, Teams, shared mailboxes, or inbox rules. If she hoped Claude would set a rule that sorts tournament mail automatically, or read a mailbox shared with other volunteers, a personal account doesn't currently allow either.